**Lots of companies use the same Claude connector for Microsoft 365. What keeps our tenant apart from theirs?**

Signed tokens do. The Microsoft 365 connector for Claude runs in a common-scoped multi-tenant configuration, and Microsoft Entra tenants in it are cryptographically separated from one another. The enforcement comes from digitally signed access tokens, each of which binds a user to their own organization's tenant.

This applies to work or school accounts, which on every Claude plan must be tied to a Microsoft Entra tenant. Within your tenant, delegated permissions narrow things further, so each person reaches only the Microsoft 365 data they already have permission for.